**Q: I assume I have to paste a ClickFunnels API key or my password into Claude to set up the connector?**

That assumption is mistaken. The ClickFunnels connector for Claude makes its connections via OAuth, an authorization method for granting an application access to an account. Its listing in the Claude marketplace says that "no passwords or API keys are shared with Claude." What you supply during setup is a set of choices: which ClickFunnels workspaces Claude can access, and which read/write permissions it has for each category. To make the connection at all, you need a ClickFunnels account with team admin access.